**Mocking up screens and flows with Claude**

For work such as sketching app screens, mapping a flow or building a prototype, Claude can arrange the result as hand-editable artboards that follow the person's own design system. Starting points include an ordinary conversation, the artifacts list, and the sidebar's Design entry where it appears. The feature is named Claude Design. Like the other artifact types (work products opened beside the chat), it is subject to an organization Owner's choice on Enterprise plans.